# Who does what in a workload authorization grant

A workload authorization grant (WAG) lets an agent in Claude Managed Agents call an OAuth-protected MCP server under its own identity rather than yours. The feature is part of agent identity and follows the Workload Authorization Grant draft specification (draft-carleton-workload-authz-grant). It is in beta, and an organization must request access at claude.com/form/workload-authorization-grants. Three parties share the work.

| Party | When | Responsibility |
|---|---|---|
| You | Once, at setup | Add a `wag` credential to a vault, then register your issuer URL |
| You | At session creation | Reference the vault, the same way as any other vault |
| Anthropic | When a session needs a token | Sign the grant, trade it for an access token, call the MCP server |
| Authorization server | On receiving a grant | Decide which OAuth scopes to grant |

**Your share.** The response to credential creation holds `auth.issuer`, a URL such as `https://identity.anthropic.com/issuers/iss_abcdefghijklmnopqrstuv`. It names your organization in every grant, is identical across all your `wag` credentials, and does not load in a browser. Register the whole URL with the MCP server's authorization server and give your agents access there. The server's documentation or admin settings tell you where. No token or secret is yours to create, store, or rotate.

**Anthropic's share.** The grant is a short-lived JSON Web Token (JWT) that identifies both the agent and the organization. Anthropic sends it to the authorization server, receives an access token, and uses that token against the MCP server.

**The authorization server's share.** The credential's optional `scope` field is a space-separated list of requested scopes, such as `tickets:read`. Asking does not guarantee receiving. When the field is absent, the authorization server either falls back to its default scope or refuses the request.